**Memo to a new teammate: where our Go retry settings live**

You asked why our queue worker barely retries its Claude API calls while one batch step retries a lot. Both behaviors come from `option.WithMaxRetries()` in the Anthropic Go SDK, applied in two places.

Start from the default. A client with no retry option has a maximum of 2 retries, so a request that keeps hitting retryable errors is attempted three times. For `client.Messages.New()` and most other methods, retryable means connection errors, timeouts, 408 Request Timeout, 409 Conflict, 429 Too Many Requests and 5xx server errors. Some create methods, such as `client.Beta.Agents.New()`, are retried in fewer cases.

Our queue redelivers failed jobs by itself, so we disable SDK retries when we construct the client. An option passed to `anthropic.NewClient` becomes the default for all requests:

```go
client := anthropic.NewClient(option.WithMaxRetries(0))
```

The batch step runs outside the queue, so its call overrides that default. A per-request option goes after the params struct:

```go
message, err := client.Messages.New(
	context.TODO(),
	anthropic.MessageNewParams{
		Model:     anthropic.ModelClaudeOpus5_6,
		MaxTokens: 1024,
		Messages: []anthropic.MessageParam{
			anthropic.NewUserMessage(anthropic.NewTextBlock("Summarize this batch.")),
		},
	},
	option.WithMaxRetries(5),
)
```

Only this call gets five retries, and every other call on the client stays at zero.

You won't find sleep logic around it. The SDK handles the pause between attempts: it waits for the time given in the response's `retry-after` header, or else it uses a short exponential backoff.